# Worked example: two blocks in one worktree-isolated Claude Code session

A developer's repository is checked out on a local disk at `/path/to/main-checkout`. Their Claude Code session is isolated in a git worktree at `/path/to/worktree`, where a guard keeps writes and commands from reaching the main checkout.

**First block: a network spelling.** Claude edits a file through a `/net` automount path, and the write fails:

```text
This write was blocked because the path is network-shaped (a UNC share or /net automount spelling) while this session's checkout is local. Isolating cannot unblock it. If the file is genuinely inside the worktree /path/to/worktree, address it by its local, plainly-spelled path instead.
```

With a local checkout, the guard has no way to verify where such a path lands. A UNC share like `\\server\share\file` is blocked for the same reason, and worktree isolation doesn't change the outcome. Claude retries with the local path, as it usually does. A blocked command's message would end with `re-run the command from its local, plainly-spelled path`.

**Second block: git aimed elsewhere.** Claude then runs a Bash command that points git at the main checkout:

```text
This session is isolated in the worktree /path/to/worktree, but this command runs git outside it, in the shared checkout or another worktree (/path/to/main-checkout). Refusing to run it — a worktree-isolated session's git commands must stay in its own worktree. Run the equivalent there, without that path.
```

A Monitor command would be refused the same way, as would one aimed at another worktree inside the main checkout. The developer again does nothing, because the message gives Claude its next step.

**A deliberate change.** Later the developer wants to act on the main checkout itself. They run that command by hand in a terminal outside the session.